**Staying close to detail when everything moves at once**

Clear ownership and fast decision rights let small teams keep hold of detail that layers of stakeholders would lose. That judgment arose in a rebuild where direction, UX, technology, pricing, and the trust model were all shifting simultaneously, along with the company's own definition of good. It is the lesson on small teams that monday.com's staff drew from rebuilding the platform around agents, as reported by Anthropic on August 20, 2026.